**Q: I'm new to the email-agent demo in anthropics/claude-agent-sdk-demos. Suppose the agent makes an action button that points at a template nobody ever wrote. What happens then?**

You get a failed result that tells you which templates do exist. In the demo's v2 actions design, a template is a TypeScript file defining an action's metadata and handler, and each button refers to one by its `templateId`. When the lookup finds nothing, the code returns this:

```typescript
if (!template) {
  return {
    success: false,
    message: `Template "${templateId}" not found. Available templates: ${availableIds.join(", ")}`
  };
}
```

The message quotes the ID that was requested and then lists the valid template IDs, separated by commas, so you can compare the bad ID against the real ones.